**Reusing a retry body for token counting**

A developer who wants to count the tokens of a retry after a Claude API refusal can't pass the credit along with it, because token counting rejects that field. There is likewise no call that inspects the credit or cancels it. Outside message threads, the API stores nothing about it at all. The field is `fallback_credit_token`, from the fallback credit beta, which lets a refused request move to another model without paying to cache the conversation twice.